**Q: I assumed that whatever I put in `autoModeRules` simply gets added on top of the built-in Auto mode rules. So I can list just my own lines in Claude Desktop on 3P, right?**

Not safely. In Claude Desktop on 3P (third-party mode), a list in `autoModeRules` that lacks `$defaults` can replace the built-in Auto mode rules. To keep them, start each list with the `$defaults` entry and put your own lines after it:

```json
{
  "soft_deny": ["$defaults", "<your rule>"],
  "environment": ["$defaults", "<a host you trust>"]
}
```

The same advice covers all four string lists: `allow`, `soft_deny`, `hard_deny` and `environment`. Check each list that you write, since `$defaults` belongs at the start of every one of them.